**In what ways is an Admin API key more powerful than a person clicking around claude.ai when it comes to project tags?**

There are two, provided the key holds the project tag scopes (project tags in the Admin API are in beta). The first is reach. In claude.ai, setting a project's tags is reserved for people who can edit that project. The Admin API key reads and sets tags on projects throughout its organization, private ones too, apart from projects that return a `404` error.

The second concerns required tag keys, meaning keys that your organization demands on newly created projects. A person in claude.ai can change such a value but cannot remove it. The Admin API key can remove it outright.